**`EnvironmentWorker.handle_item()` inputs in a per-session container**

`handle_item()` (`handleItem()` in TypeScript, `HandleItem()` in Go) services one claimed work item for a self-hosted Claude Managed Agents session. In a per-session container it needs no arguments, as in this Python call:

```python
EnvironmentWorker(client, workdir="/workspace").handle_item()
```

It reads the IDs from `ANTHROPIC_SESSION_ID`, `ANTHROPIC_WORK_ID` and `ANTHROPIC_ENVIRONMENT_ID`, and the per-session secret from `ANTHROPIC_WORK_SECRET`. You can instead pass the secret explicitly as `work_secret=` in Python, `workSecret` in TypeScript or `WorkSecret` in Go.